For colors described as colorblind-friendly, one set of Python constants covers categorical, sequential and diverging use:

```python
PALETTE_CATEGORICAL = ['#4C72B0', '#DD8452', '#55A868', '#C44E52', '#8172B3', '#937860']
PALETTE_SEQUENTIAL = 'YlOrRd'
PALETTE_DIVERGING = 'RdBu_r'
```

The first entry of the categorical list, `PALETTE_CATEGORICAL[0]`, is `'#4C72B0'`, and it colors the bar chart and histogram examples that follow the setup. Both the constants and the colorblind-friendly label come from the data-visualization skill in Anthropic's Data Analyst plugin, found in anthropics/knowledge-work-plugins.